**`client.organization.plugins.versions.retrieve` and `.download`**

`client.organization.plugins.versions.retrieve(version, { ...params })` in the Anthropic TypeScript SDK returns a `PluginVersion` from GET /v1/organizations/plugins/{plugin_id}/versions/{version}. `client.organization.plugins.versions.download(version, { ...params })` returns a `Response` from GET /v1/organizations/plugins/{plugin_id}/versions/{version}/content. Watch the argument order: although the plugin ID appears earlier in the URL, the first argument of both methods is the version, not the plugin ID.

```ts
await client.organization.plugins.versions.retrieve(version, { ...params }); // PluginVersion
await client.organization.plugins.versions.download(version, { ...params }); // Response
```